Passing a knockout search, the preliminary screen of a proposed trademark, has not kept clients from being sued over their marks. For that reason, a triage that reports "no obvious conflicts" should be read as having turned up nothing, which is different from the mark being clear. Both points are warnings given by `clearance`, the trademark first-pass skill in the `ip-legal` plugin of Anthropic's GitHub repository anthropics/claude-for-legal.